Every FLSA back-pay answer from a Claude for Legal skill should address the inclusions, the 0.5× vs. 1.5× posture, the liquidated-damages doubling and the SOL (statute of limitations) lookback. Leaving the regular-rate formula to the chance that the model recalls the right provision is the failure that the contributing guide of anthropics/claude-for-legal wants to prevent. Its remedy is to write those four elements into the skill as a §207(e) checklist.